# Four requests compared: how the task-management skill handles each

The productivity plugin in the GitHub repository anthropics/knowledge-work-plugins includes a task-management skill that pairs common user phrases with instructions for Claude. All of them act on `TASKS.md`, a Markdown task list with sections such as Active, Waiting On and Done.

| User says | Section involved | What the skill tells Claude to do |
|---|---|---|
| "what's on my plate" or "my tasks" | Active and Waiting On | Read `TASKS.md`, summarize both sections, and highlight anything overdue or urgent |
| "what am I waiting on" | Waiting On | Read that section and note how long each item has been waiting |
| "add a task" or "remind me to" | Active | Add the item as `- [ ] **Task**`, with who it's for and the due date if provided |
| "done with X" or "finished X" | Done, as the destination | Find the task, mark it complete, date it and move it |

The first two requests are questions about the list. They differ in scope and in emphasis: the plate question spans two sections and calls out overdue or urgent items, while the waiting question covers one section and reports elapsed time.

The other two requests change the file. Adding creates a new unchecked line in Active and includes context only where the user supplied it. Completing takes five steps: locate the task, turn `[ ]` into `[x]`, apply strikethrough as `~~task~~`, record the completion date, and move the line to the Done section.